High on a mountain, a ski resort's snow-report service computes lift status for its agent. The computation succeeds, the network blips while the answer is being sent, and that lookup never completes in the conversation.

A tool call in a Claude Managed Agents session waits until it has an answer, so a reply that fails to send leaves the call open. With async tools (sessions created with `async_tools={"type": "enabled"}`), the rest of the session can stay `running`, and an idle event for that call might never come. The fix in the Python SDK is to raise the retry count for these replies with `with_options`:

```python
def send(reply) -> None:
    client.with_options(max_retries=100).beta.sessions.events.send(session.id, events=[reply])
```

The same helper carries both kinds of reply: `user.tool_confirmation` events, which allow or deny a call, and `user.custom_tool_result` events, which deliver a custom tool's output.